Two community volunteers are drafting proposals for the Model Context Protocol (MCP). One wants to reorganize how contributors work together, and the other is collecting advice for server authors that binds nobody. Neither writes much code, and both worry that they must produce test scenarios to finish.

They don't. SEP-2484 (created 2026-03-27), which requires conformance tests before certain SEPs (MCP proposals) reach `Final`, exempts two whole types. Process SEPs cover governance, workflow and community structure, which fits the first volunteer's draft. Informational SEPs cover guidelines and best practices without normative force, which fits the second.

The requirement applies only to Standards Track SEPs that introduce or modify observable protocol behavior, meaning behavior a conformant peer can detect. The volunteers' Process and Informational SEPs need neither a conformance scenario nor a traceability file.